**Closing the tab, archiving and deleting Claude Code cloud sessions**

A Claude Code cloud session isn't tied to the browser tab that shows it. Closing the tab or navigating away doesn't stop the session, which continues in the background until Claude finishes the current task and then idles. The sidebar offers two actions for managing a session: archive, which hides it from your list, and delete. Cloud sessions run on cloud infrastructure, Anthropic-managed by default.